**I learned that system prompts belong in the top-level `system` field. Should my middleware move stray `role: "system"` messages there?**

Leave them where the caller put them. On the Claude API, moving a mid-conversation `role: "system"` message into the top-level `system` field invalidates every thinking block in the conversation. Preserved thinking runs a prefix check on each replayed `thinking` block to confirm that the conversation before it is unchanged, and this move counts as an edit. Mid-conversation system messages that stay in place and are replayed verbatim pass the check. The rule matters most for a library, proxy or gateway, because its users cannot see or fix a rewrite made on their behalf.